Lucía, a developer at a game studio, tags running jobs with her own labels. She wants to change one label and remove another without resending or losing the rest. The Claude API's beta Update Work Item endpoint fits because it updates a work item's metadata with merge semantics:

```
POST /v1/environments/{environment_id}/work/{work_id}
```

The `BetaSelfHostedWorkUpdateRequest` object carries a `metadata` patch. Setting a key to a string upserts it, meaning the key is added or overwritten. Setting a key to null deletes it. Omitting the `metadata` field preserves the existing metadata. With two labels of her own choosing, Lucía sends:

```json
{"metadata": {"owner": "lucia", "draft": null}}
```

This request upserts `owner` and deletes `draft`.